A developer building a browser extension wants users to demonstrate tasks for Claude to follow later. His first question is what to store each time someone clicks or types.

Anthropic's May 13, 2026 guide to computer and browser use makes the "workflow step," a single action captured during recording, the fundamental unit. Each step bundles what was done, where it happened, and what the screen looked like. In the example Python dataclass, `action`, `description` and `timestamp` are required, and the rest are optional. Selectors are more robust to layout changes, while coordinates give a visual fallback when selectors break.

```python
from dataclasses import dataclass, field
from typing import Literal, Optional

@dataclass
class WorkflowStep:
    action: Literal["click", "type", "navigate", "scroll", "select"]
    description: str                         # Human-readable, e.g. "Click the Submit button"
    timestamp: float
    selector: Optional[str] = None           # CSS selector or XPath
    coordinates: Optional[dict] = None       # {"x": int, "y": int}
    url: Optional[str] = None
    screenshot: Optional[str] = None         # Base64-encoded screenshot
    viewport_dimensions: Optional[dict] = None  # {"width": int, "height": int}
    speech_transcript: Optional[str] = None  # Voice narration, if captured
    value: Optional[str] = None              # For type actions
```